# Gallery view and speaker view compared

The custom video guide in the partner-built Zoom plugin for Claude shows two layout classes for a Zoom Video SDK web app. `GalleryView` puts participants in a grid of equal cells. `SpeakerView` enlarges one person, the active speaker, and puts the rest in a thumbnail strip. Both draw with `stream.renderVideo`, whose last argument is a quality level from 1 to 4.

| Aspect | `GalleryView` | `SpeakerView` |
|---|---|---|
| Who appears | Up to `maxPerPage` participants (default 25) | Active speaker, plus everyone else as thumbnails |
| Size | Container's `clientWidth` and `clientHeight` divided into cells | 1280x720 main video, 160x90 thumbnails |
| Quality | 2 for every cell | 4 (high) for the speaker, 1 (lower) for thumbnails |
| Redraw trigger | A participant is added or removed | The active speaker changes |

The gallery computes its shape from the number of participants shown:

```javascript
const cols = Math.ceil(Math.sqrt(count));
const rows = Math.ceil(count / cols);
```

Speaker view uses fixed sizes and adds a guard. Its `setActiveSpeaker` method opens with `if (this.activeSpeaker === userId) return;`, so nothing is re-rendered when the new speaker is already the current one.

The two classes also learn about changes differently. `GalleryView` recomputes its layout inside `addParticipant` and `removeParticipant`. The speaker view is driven by an SDK event, and it switches only when the payload carries a `userId`:

```javascript
client.on('active-speaker', (payload) => {
  if (payload.userId) {
    speakerView.setActiveSpeaker(payload.userId);
  }
});
```